Is a configuration change meant for the agent itself or for just one run? In Claude Managed Agents, an update that changes the agent produces a new version, and later sessions that use the latest version pick it up. A change for one session, like an added tool or a trial of another model, shouldn't version the agent. It belongs in the session-creation request, in the third form of the `agent` parameter after the string ID and the `{"type": "agent"}` object. That form is `agent_with_overrides`.